A site reliability engineer has Claude Code write and run cleanup scripts on a staging server. She worries about recursive deletes that are less obvious than a plain command, such as one whose target arrives as a script argument or one wrapped inside a quoted shell string.

Claude Code has a dangerous-`rm` safety prompt, and version 2.1.261, released September 4, 2026, widened what it catches. The prompt began to also catch `rm -rf` on positional parameters, meaning arguments referred to by position, and `rm -rf` inside double-quoted `sh -c` scripts. Those are the two forms she was concerned about. To get the wider coverage, she confirms with `claude --version` that the server runs 2.1.261 or later.